The data engineer at a ticketing startup has sent Ravi, the organization's admin, a token for a read-only Snowflake user and the account's host name. Ravi's job is to make Claude able to query the warehouse from team channels, and he wants to know where those two values go.

They go into Claude Tag's Snowflake connector:

1. Open **Organization settings > Claude Tag > Claude's connectors**.
2. Click **Add** and select **Snowflake**.
3. Fill in the connect form with the programmatic access token and the account's host.
4. Click **Connect** to save the connector.

Before the last step, Ravi should know that the first credential added for a service from this tab is on in every workspace and channel as soon as it is saved. Narrower reach needs to be looked into before he saves.